**Auto mode classifier in Claude Code: remotes, forks and external repositories**

Claude Code's auto mode classifier reviews actions instead of prompting you, and by default it blocks changing where pushes go with either of these commands unless you named the new remote:

```bash
git remote set-url
git remote add
```

It also blocks opening a pull request against a different repository or organization, forking with `gh repo fork`, and pushing to a third-party repository, unless you named that external target.